A developer building a real-estate listing writer created her workspace in `us-west-2` and notes in the architecture diagram that the model therefore runs in that region. A reviewer asks whether that's true.

It isn't, on Claude Platform on AWS, the Anthropic-operated service accessed through AWS. The region a workspace is bound to decides two things: which gateway endpoint the app calls, and where AWS-side resources (IAM, CloudTrail and billing) are scoped. It doesn't fix the location of model inference.

Pinning inference to a geography is a separate setting. She can send `inference_geo` on every request, for example `inference_geo="us"` on Claude 4.6 and later models, which keeps inference in US data centers at a 1.1x pricing multiplier. She can also configure a workspace default with `default_inference_geo`. With neither set, requests use `global`.